Marta runs a small translation agency, and a colleague mentioned that a feature she relied on for handing work to Claude had disappeared. She wants to know whether this is a glitch on her machine or an actual change.

It is an actual change. Anthropic's Claude changelog entry dated December 11, 2026 announced that Dispatch in Claude Cowork is now retired for everyone. The entry carries the label "Deprecated," lists Claude as the product, and names Desktop as the surface it concerns. Because the retirement applies to everyone, Marta's experience does not depend on her plan or her computer. The same entry noted that Dispatch data could still be saved from the Claude Desktop app for a limited time.